**A 400 error from a mismatched thinking block**

Changing the messages that precede a thinking block, or sending a thinking block created in another conversation, causes that block to fail the conversation check in the Claude beta Messages API. By default the outcome is a 400 error that fails the whole request, which corresponds to the value `"error"`. The alternative value, `"drop_block"`, lets the request go through by removing the offending blocks, at the cost of hiding their reasoning from the model. These two values make up the type `BetaThinkingPrefixMismatchBehavior`.